Adding a color theme to the Claude Customer Support Agent quickstart, or recoloring one that already exists, is done by adjusting color values in a single file. Every theme is an entry in an exported `themes` object, split into a light mode set and a dark mode set. The README illustrates the shape with the `neutral` theme:

```javascript
export const themes = {
  neutral: {
    light: {
      // Light mode colors for neutral theme
    },
    dark: {
      // Dark mode colors for neutral theme
    }
  },
  // Add more themes here
};
```

The file in question is `styles/themes.js`.